Before any large change, Ingrid, an engineering manager, asked Claude Code to draw up a plan, and she liked her team to review those plans together. Her habit was to find each plan file afterwards and copy it into a folder the team already watched, a step she often forgot.

Claude Code 2.1.9 (January 16, 2026) added the `plansDirectory` setting to customize where plan files are stored. By setting `plansDirectory` to the folder she wanted, Ingrid had the plan files stored there from the start, and the copying step disappeared.

The setting arrived in 2.1.9, so she first confirmed that her installation was on that release or a later one:

```bash
claude --version
```